At an architecture firm, Priya manages the Claude organization that her colleagues use. Proposals and slide decks have started coming out in many different layouts, and she wants to know whether she can decide which starting formats the whole firm works from, or whether each person always picks their own.

The decision sits with her role. When Anthropic announced that Claude Docs, Claude Slides, and Claude Design were out of beta and available on every plan, its changelog also said that "admins choose which artifact templates their organization uses." An admin is the person who administers a Claude organization, and a template is a preset starting format for an artifact. Since Priya is an admin, she is the one who selects which templates the firm uses. A colleague who wants a different set would take that request to her.